A data analyst joining a news video team does not yet know what she can measure in the company's Bitmovin playback data, how she can narrow results down, or which licenses the account has. She wants to learn this from Claude before writing any reports.

Five Observability tools in the Bitmovin connector for Claude address these questions. For filters, the connector lists `observability_getAvailableFilters` and `observability_searchFilters`. For metrics, it lists `observability_getAvailableMetrics` and `observability_searchMetrics`. For licenses, it lists `observability_peekAllLicenses`.

Filters and metrics follow the same pattern in their names, with one tool to get what is available and one to search. The analyst can find all five names in the tool list on the connector's page in the Claude marketplace.